**Q: I'm working over SSH on a remote box, and `quickdesign login` just sits there after I sign in through the browser. Is there another way to get the token into the terminal?**

Yes, the QuickDesign CLI (`@quickdesign/cli`) has a manual paste fallback. Normally the token reaches the CLI over a loopback handshake, meaning the browser sends it back to localhost. Some environments can't deliver it that way: corporate VPNs, containers, remote SSH sessions, and browsers that block HTTPS→localhost.

While `quickdesign login` is running, the browser tab also shows the access token in a copy box. Paste it into the same terminal where `login` is waiting and press Enter, and the CLI accepts it directly. Both paths run in parallel; whichever finishes first wins, and the other is cancelled cleanly.